`high`, `medium` and `max` serve different needs on Claude Opus 4.7. They are levels of effort, the Messages API's `output_config.effort` control for token spending. `high` suits advanced use cases and is often the best balance of quality and token efficiency. `medium` suits the average workflow that wants good results at reduced cost. `max` should be held back for frontier problems: on most workloads it adds significant cost for relatively small quality gains, and on some structured-output or less intelligence-sensitive tasks it can lead to overthinking.